While reviewing Terraform state for a university research lab, Mei sees a channel identifier beginning with `slch_` under the lab's Slack workspace. She expected something like `C0456EFGH` and suspects that the value is wrong.

The prefix is the expected one. The lab uses the Anthropic Terraform provider (public beta), whose `anthropic_beta_claude_tag_slack_workspace` resource has a read-only `sources` schema with an entry per setting. Under those entries, the `slack_channel` source has a single attribute, a read-only string named `slack_channel_id`. It is the channel's identifier, and it starts with `slch_`.

```text
sources.instructions.slack_channel.slack_channel_id
sources.model.slack_channel.slack_channel_id
```

The form that Mei had in mind is Slack's own identifier for a channel, which starts with `C` or `G`. The resource holds that kind in a different place, as `channel_id` inside `slack_grid_channel.slack`.